The reg-gap-analysis skill, part of the ai-governance-legal plugin in Anthropic's anthropics/claude-for-legal repository, includes an instruction on uncertainty. When an AI regulation is genuinely ambiguous, Claude is to say so and not paper over the uncertainty. The skill's stated reason is that legal teams need to know when they are on solid ground and when they are making a judgment call.